Lena, a computer vision researcher, wants to run her analysis on slides shared in Zoom. Frames are reaching her Windows program, and she now needs each image's size and its bytes.

Both come from the callback's argument. In the Zoom Meeting SDK for Windows, `onRawDataFrameReceived` is called when a share frame arrives and passes a `YUVRawDataI420*`. As the example in the partner-built Zoom plugin (Anthropic's knowledge-work-plugins repository) shows, `GetStreamWidth()` and `GetStreamHeight()` give the dimensions. `GetYBuffer()`, `GetUBuffer()` and `GetVBuffer()` give the three planes as `char*` buffers, Y for luminance and U and V for chrominance.

```cpp
void ZoomSDKShareRendererDelegate::onRawDataFrameReceived(YUVRawDataI420* data) {
    if (!data) return;
    unsigned int width = data->GetStreamWidth();
    unsigned int height = data->GetStreamHeight();
    char* yBuffer = data->GetYBuffer();
    char* uBuffer = data->GetUBuffer();
    char* vBuffer = data->GetVBuffer();
}
```

`ZoomSDKShareRendererDelegate` is the example's subclass of `IZoomSDKRendererDelegate`. Lena's analysis goes after the buffer calls.